**When token budgets and user_profiles were added**

Token budgets and `user_profiles` were introduced to the Anthropic C# SDK's package for Amazon Bedrock in mid-April 2026, in the same release that added the model `claude-opus-4-7`. The date was 2026-04-16. C# developers looking for the version that first listed all three will find it as Anthropic.Bedrock 0.5.0.